`permission_policy` inside an agent toolset's `default_config` takes a keyed object in the Anthropic Terraform provider (beta), not an object with a `type` field. What the Managed Agents API accepts as `{"type": "auto"}` appears in HCL with the type value promoted to the key:

```hcl
default_config = { permission_policy = { auto = {} } }
```

Choosing `auto` has a runtime consequence. A tool call can pause until your client approves or denies it, so the client must be able to give that decision.